`aws-external-anthropic:CreateBatchInference` is the AWS IAM action that authorizes `POST /v1/messages/batches`, the batch creation route on Claude Platform on AWS. Synchronous requests to `POST /v1/messages` fall under a different action, `CreateInference`. A deny on `CreateBatchInference` leaves synchronous calls unblocked, and a deny on `CreateInference` leaves batch creation unblocked. Any policy intended to prevent all model calls must therefore name the two actions together in its deny.